**Q: Once an official MCP extension repo has its own maintainers, do they have the last word on its extensions?**

They run it day to day, but the last word stays with the core maintainers. Under SEP-2133, the Model Context Protocol (MCP) proposal created on 2025-01-21, each official extension repository (an `ext-` repository such as `ext-auth` or `ext-apps`) has a set of maintainers identified in its MAINTAINERS.md. The core maintainers appoint them, and they are responsible for the repository and the extensions in it. Day-to-day governance is delegated to them. The core maintainers retain ultimate authority over official extensions, which includes the ability to modify, deprecate or remove any extension. SEP-2133 preserves this model as accepted and does not show later changes.